A warehouse app lets an agent ask for stock counts, but the lookup function lives in the developer's own Python service. The developer needs to know when the agent wants a lookup, what it wants looked up, and whether to go ahead.

In Claude Managed Agents this is a custom tool, meaning a tool declared on the agent and run by the client. Each invocation shows up in the session's event stream as an `agent.custom_tool_use` event. `event.name` identifies the tool and `event.input` holds its arguments. The `evaluated_permission` field decides whether the client runs the tool, so the service checks it before executing anything.

```python
import json

with client.beta.sessions.events.stream(session_id=session.id) as stream:
    for event in stream:
        if event.type == "agent.custom_tool_use":
            print(event.name, json.dumps(event.input), event.evaluated_permission)
```

The code uses the Anthropic Python SDK with an existing `client` and `session`.